**Which C# SDK release covers these tool features?**

Code that wants typed tool calls from the computer and browser toolsets needs the Anthropic C# SDK release of 2026-10-07, numbered 12.54.0. Defining tools inline, or pinning the tool list for MCP (Model Context Protocol), became possible earlier. Those two features, called inline tool definitions and MCP tool-list pinning (beta), came with the release of 2026-09-22, numbered 12.50.0.